**Validating a commit made by a plugin command**

A Claude Code plugin command can set up work that a hook then validates, since hooks run by themselves when their events occur. In Anthropic's example, a command with `allowed-tools: Bash(git:*)` runs `git add $1` and `git commit -m "$2"`, then documents the interaction in its own text, as authors are advised to do:

```markdown
Note: This commit will trigger the plugin's pre-commit hook for validation.
Review hook output for any issues.
```

The plugin-dev command-development skill's plugin-features reference titles this technique "Coordinating with Plugin Hooks".